**Q: I'm writing help-center copy for our new "log in with Claude" option. What does the person go through, in order, and when does our side get involved?**

Signing in with Claude, a beta feature, has four steps:

1. The person picks Claude, either from your connector or from your login page, and signs in to Claude.
2. Claude displays an approval page with your app's name and its request: an account identifier, plus email address and name if you asked for them.
3. The person approves, and the browser comes back to your server.
4. Your app gets a signed ID token containing those details.

After the initial choice, your server's part resumes at step 3. Behavior can change during the beta.